**Q: One of my engineers is on a custom role set to "All generally available" capabilities, but she still can't get into Claude Security. Shouldn't that setting cover everything?**

It doesn't cover this one yet. Claude Security, the vulnerability-scanning capability built into Claude, is in beta on Enterprise plans, and while it remains in beta the "All generally available" capability setting leaves it out.

A member on a custom role needs two capabilities to use it: **Claude Security** and **Claude Code**. Having only one of them isn't enough. Open her custom role's configuration and confirm that both capabilities are granted, since the broad setting won't supply Claude Security for her during the beta.